**Q: A colleague told me the placeholders in Prior Authorization Review skill templates should be typed exactly as documented, brackets and all. Is she being fussy or is that real advice?**

She is right. The template guide for the Prior Authorization Review skill, a Claude Code skill in anthropics/healthcare, advises keeping placeholders exact in both spelling and brackets, and gives `[MEMBER_NAME]` as its example. Placeholders are the bracketed names that the skill replaces automatically when it builds a notification letter from a custom template. The same guide recommends testing each template by running a test prior authorization (PA) request, which lets you verify the formatting of the letter that comes out.